**Only 14 tools: is tool search overkill?**

*I thought the tool search tool was meant for giant catalogs with thousands of entries. We have 14 tools today on the Claude API and add a couple each month.*

Your setup already qualifies on two counts. Tool search lets Claude discover and load tool definitions on demand instead of receiving all of them up front, and any one of these conditions is reason to use it:

- You offer 10 or more tools.
- Your definitions take up more than 10k tokens.
- Tool selection gets less accurate as you add tools.
- You combine several MCP servers (200+ tools).
- Your tool library keeps growing.

Fourteen tools clears the first threshold, and monthly additions match the last one.